A developer who wants a Claude Code session on their laptop labeled `CC-4410` can do so if their Claude Enterprise organization is eligible and the session is outside any claude.ai project; local Cowork sessions allow the same. Whichever Claude Compliance API local session endpoint you call (list, retrieve or messages), the label is returned as `"tags": {"cost_code": "CC-4410"}`. The feature is called tags, and the object shares its format with the one on chats.